The Authentication events tab in the Claude Console lists the token exchanges that a workload makes through Workload Identity Federation (WIF). For a workload using Idira Secure Workload Access (SWA), each exchange trades a JWT-SVID, a short-lived JWT carrying the workload's SPIFFE ID, for an Anthropic access token to call the Claude API. When an exchange fails with a `401` `authentication_error`, the tab shows the reason, such as `jwt_issuer_mismatch` or `match_subject_prefix`, and that reason determines which fix to apply.